**How to handle unfamiliar variants in Claude Managed Agents session events**

Several union types in the beta Claude Managed Agents session Events API can contain variants that a client has not seen before. These steps cover the documented cases.

1. **Choose how to read events.** Call List Events at `GET /v1/sessions/{session_id}/events` or Stream Events at `GET /v1/sessions/{session_id}/events/stream`. The third endpoint, Send Events, is `POST /v1/sessions/{session_id}/events`.

2. **Add a fallback for tool evaluations.** `BetaManagedAgentsAgentToolEvaluation` identifies the resolved `permission_policy` that produced `evaluated_permission`. Its listed variants are AlwaysAllow, AlwaysAsk and Auto, and under auto it carries the judgement. Because it is an open union, clients must tolerate unknown variants.

3. **Do the same for auto judgements.** `BetaManagedAgentsAgentAutoEvaluatedPermission` is the judgement that the server makes per invocation under the auto permission policy, with Allow, Ask and Deny variants. It is also an open union. Its type always equals the event's top-level `evaluated_permission`.

4. **Branch on how a workflow run ended.** `BetaManagedAgentsWorkflowRunResult` has three variants: `BetaManagedAgentsWorkflowRunResultCompleted`, `BetaManagedAgentsWorkflowRunResultErrorObject` and `BetaManagedAgentsWorkflowRunResultStopped`. A related type, `BetaManagedAgentsWorkflowRunPhase`, represents a phase declared by the run's plan.

5. **Fall back to the result when an error type is new.** `BetaManagedAgentsWorkflowRunErrorObject` says why a workflow run did not finish or was not created. Timeout, Program and Unknown errors are among its variants, and more types may be added. When a `workflow_run.status_ended` event has an error `type` that the client does not recognize, the client should rely on the event's `result.type`.